Twelve reporters share a fact-checking assistant, and each has a personal login to a photo archive. The newsroom's developer planned twelve copies of the agent, one per login.

One agent is enough with the MCP connector in Claude Managed Agents (beta, header `managed-agents-2026-04-01`). Declaring the archive's Model Context Protocol (MCP) server at agent creation involves no authentication token. Credentials arrive later, at session creation, through a vault: a collection of credentials registered once and referenced by ID. In the Python SDK:

```python
session = client.beta.sessions.create(
    agent=agent.id,
    environment_id=environment.id,
    vault_ids=[vault.id],
)
```

Starting each reporter's session with that reporter's vault lets every session authenticate with its own credentials, while the reusable agent definition contains no secrets.